**Q: After my Python code might have fallen back from `claude-opus-5-5`, how do I detect the refusal and see the final response's model?**

Inspect `response.stop_details`, retry on the fallback model with the fallback credit token (Messages API beta), and print `response.model` at the end:

```python
client = anthropic.Anthropic()
messages = [{"role": "user", "content": "How do I prevent buffer overflows in C?"}]

def send(model, messages, token=None):
    return client.beta.messages.create(
        model=model,
        max_tokens=1024,
        cache_control={"type": "ephemeral"},
        messages=messages,
        fallback_credit_token=token or anthropic.omit,
        betas=["fallback-credit-2026-07-01"],
    )

response = send("claude-opus-5-5", messages)
details = response.stop_details
if details and details.type == "refusal":
    token = details.fallback_credit_token
    response = send("claude-opus-4-8", messages, token)
print(response.model)
```

The `if details and` guard skips the retry when there are no stop details. On a refusal, the same messages go to `claude-opus-4-8` along with the token, which must happen within 5 minutes. Some refusals have no token, and that retry can run and bill server tools again.